Plain-text storage in Terraform state applies to three kinds of content managed by the Anthropic Terraform provider (`anthropics/anthropic`, beta): system prompts, memory content and inline skill files. State is the record Terraform keeps of the resources it manages, and these values sit in it as readable text. Put that state in a backend that is encrypted and has access control. Secrets follow a different path and belong in write-only arguments, whose names end in `_wo`.